**Is extended thinking only a preview on Foundry or Google Cloud?**

*A colleague told me fixed thinking budgets are stable only on Anthropic's own API and experimental everywhere else. We're weighing Microsoft Foundry against Google Cloud.*

Your colleague is mistaken. Extended thinking, which sets Claude's thinking budget with `budget_tokens`, is stable on the Claude API and on each of these platforms:

- Microsoft Foundry
- Claude Models on Google Cloud (Anthropic managed)
- Claude Models on Google Cloud (Google managed)
- Claude Platform on AWS
- Amazon Bedrock
- Amazon Bedrock (bedrock-runtime)

Both of your candidates are covered. Stable platform status doesn't change the feature's standing, though: extended thinking is a deprecated setting for earlier Claude models, meant for use where adaptive thinking isn't available.